**Signaling required versus optional resources in MCP**

To hint that a resource is effectively required, a Model Context Protocol (MCP) server rates it 1, the "most important" end of a numeric scale. Rating it 0 places it at the "least important" end, where the resource is entirely optional. The scale runs from 0.0 to 1.0, so a value such as 0.8 is also valid:

```json
{
  "uri": "file:///project/README.md",
  "name": "README.md",
  "annotations": { "priority": 0.8 }
}
```

The field that carries this rating in specification version 2026-07-28 is the optional `priority` annotation.